**Trying to picture the tree before I deploy. If I wrap an Anthropic Ruby SDK call in `tracer.in_span`, is the Claude API span a direct child of my span?**

There is one level in between. Consider this block, where `tracer` is your application's OpenTelemetry tracer:

```ruby
tracer.in_span("summarize_issues") do
  # ... send the session event ...
end
```

An Anthropic Ruby SDK call made inside it gives three nested levels:

1. The outermost is your application's span, named `summarize_issues`.
2. Inside that sits the SDK span.
3. Inside the SDK span sits the API span.

So your span contains the SDK span, and the SDK span contains the API span. The nesting comes from placing the SDK call within the `do ... end` block of your own span.